**Using AWS credentials to delete a vault**

AWS credentials take the place of an Anthropic API key in the curl example that deletes a vault on Claude Platform on AWS through the beta Delete a Vault endpoint. The access key ID and secret go to curl as `--user "$AWS_ACCESS_KEY_ID:$AWS_SECRET_ACCESS_KEY"`. The session token goes in a header, `-H "x-amz-security-token: $AWS_SESSION_TOKEN"`. The signing scheme is AWS SigV4, which curl applies through this option:

```bash
--aws-sigv4 "aws:amz:$AWS_REGION:aws-external-anthropic"
```